Whether resending a refused attach request is worthwhile can depend on where your customer-owned bucket lives (External Storage, under the Enterprise Frontier Safeguards beta). For one failure involving `transcripts_storage`, a Google Cloud Storage bucket can be retried once you've followed the error's `message`, whereas an Amazon S3 bucket gains nothing from a retry and the `message` gives the reason. The Admin API marks this case with a 400 error, an `error.details.error_code` of `storage_verification_failed`, and a single object in `error.details.failed_checks` whose `check` is `transcripts_support`.